**Grepping our Claude Sonnet 5.5 code before a move to Claude Opus 5.6. Any particular string to hunt for?**

Search for this thinking type:

```text
between_tools
```

Claude Opus 5.6 rejects it, so every Messages API request that sets it needs to change. Either omit `thinking` or set its type to `"adaptive"`; adaptive thinking is on either way. One item won't show up in a code search: Claude Opus 5.6 has a data retention requirement, and a request that doesn't meet it can return a 400 error. The move from Claude Sonnet 5.5 also brings a lower default effort and higher input and output prices, and these are not the only changes.